Jonas is adding a trash icon to each row of an internal chatbot's history list. From experience with other tools he knows that colleagues click such icons by accident and then ask him to bring the conversation back.

The Claude Agent SDK for Python (`claude-agent-sdk` v0.1.51 or later) offers `delete_session(session_id, directory=...)`, but it is a hard delete that removes the session's transcript file. For a user-facing interface, a soft delete is usually the safer default. The app attaches a tag, a single string set with `tag_session()`, and leaves tagged sessions out of the list view. The data stays recoverable.

```python
from claude_agent_sdk import list_sessions, tag_session

tag_session(session_id, "__hidden", directory=PROJECT_DIR)
visible = [s for s in list_sessions(directory=PROJECT_DIR) if s.tag != "__hidden"]
```

Passing `None` to `tag_session()` clears the tag, which gives Jonas his undo. He keeps `delete_session()` for cases where the file should really be gone.